**Q: Shell only, no Python. Need the text of a PDF, ideally just a few pages and with the layout kept. Which tool?**

Use pdftotext, a command-line tool that is part of poppler-utils. The `pdf` skill in Anthropic's claude-agent-sdk-demos research-agent shows three forms:

```bash
# Extract text
pdftotext input.pdf output.txt

# Extract text preserving layout
pdftotext -layout input.pdf output.txt

# Extract specific pages
pdftotext -f 1 -l 5 input.pdf output.txt  # Pages 1-5
```

The plain form takes the input PDF and the output text file. Adding the `-layout` flag preserves the layout. The `-f` and `-l` flags limit extraction to a page range, so `-f 1 -l 5` covers pages 1-5.